**Exit codes of the Zoom RTMS example bot**

Exit code 1 and exit code 0 mark the two ways the Zoom plugin's complete Real-Time Media Streams (RTMS) bot ends, in the example kept in Anthropic's knowledge-work-plugins repository. Code 1 follows an error thrown during setup, which the `catch` block of `main()` reports with an ABORT log line. Code 0 comes from a graceful stop, where the sockets are first closed through `rtms.cleanup()` in the handler registered for `SIGINT`.

```javascript
} catch (error) {
    console.error('[RTMS] ABORT:', error.message);
    process.exit(1);
}
```